When one agent works as a subagent for another on a self-hosted Claude Managed Agents server, pausing only the subagent leaves the other agent's `/workspace` files unprotected. That other agent is the coordinator, and its session isn't paused along with the subagent. The coordinator's sessions list the subagent in `agent.multiagent`, written `Agent.Multiagent` in the C# and Go SDKs. Until a coordinator gets its own pause request, the subagent's pause doesn't cover its files.